**Why a cell shows `1500.0%`**

A cell reads `1500.0%` when the number `15` is stored under a `0.0%` format. Getting `15.0%` requires storing the fraction `0.15`. For that reason, Anthropic's xlsx skill tells Claude to keep percentages in financial models as fractions and format them `0.0%`, except where the user's instructions or the conventions of an existing file point elsewhere.